**Q: Suppose nobody opens our EFS bucket for four days and a Safety Case is sitting in it. How much time is left?**

If Anthropic sent the case four days ago, three days remain. Under Enterprise Frontier Safeguards (EFS), a beta feature on Claude Models on Google Cloud (Anthropic managed), you have 7 days to respond to a Safety Case, and those days are counted from the moment Anthropic sends it. When someone on your side first notices the case has no effect on the count.

Reviewing Safety Cases is your team's job on an EFS workspace, because Anthropic Human Review is always off there. Monitor the storage bucket that you connected to the workspace so that part of the 7 days isn't lost before anyone starts.